**Case study: trying the sample MCP server through a tunnel on managed Kubernetes**

A platform team with research-preview access to MCP tunnels on Claude Platform wants a first test on its managed Kubernetes cluster. Nobody has configured Workload Identity Federation, and the team prefers to leave it that way, so it picks manual provisioning. It accepts what `setup.enabled: false` implies: the Helm chart makes no API calls, the setup component (the part that would fetch the tunnel token and generate certificates) never runs, and no CronJob renews the certificate.

The team starts from the chart's defaults:

```bash
helm show values \
  oci://us-docker.pkg.dev/anthropic-public-registry/charts/mcp-tunnel \
  --version 2.1.0 > values.yaml
```

Five settings are edited: the setup switch, the names of the two Secrets that the team created, the tunnel domain, and the routes. The only route leads to the sample server, an in-cluster Service called `hello-mcp` on port 9000.

```yaml
setup:
  enabled: false
external:
  tunnelTokenSecretName: mcp-tunnel-token
  serverCertSecretName: mcp-tunnel-cert
gateway:
  config:
    tunnel_domain: YOUR_TUNNEL_DOMAIN_HERE
    routes:
      echo: http://hello-mcp:9000
```

One engineer then looks at the cluster's Service CIDR, the range from which Service addresses are assigned, and finds it outside the standard private ranges, as happens on some managed distributions. Because `echo` targets an in-cluster Service, the team adds `gateway.config.upstream.allowed_ips` to the same file for upstream IP validation.

Before installing, it renders the manifests and reads them. A programmatic deployment would use exactly this command too:

```bash
helm template mcp-tunnel \
  oci://us-docker.pkg.dev/anthropic-public-registry/charts/mcp-tunnel \
  --version 2.1.0 \
  -n mcp-tunnel \
  -f values.yaml > rendered.yaml
```